Network egress is the setting that controls what Claude Cowork can reach when running code, and an organization's network and data policies should drive it. It does not govern web search, which lets Claude search the web in Chat and Claude Cowork. Owners switch web search on or off in Organization settings > Capabilities. Users on a custom role additionally need a role that grants web search.